`model`, `max_tokens` and top-level `cache_control={"type": "ephemeral"}` keep identical values on the create and continue requests in the Python pattern for sending `thread` yourself. A message thread (beta, Messages API) is a conversation that the server stores briefly: a create request starts it and a continue request adds turns. `system` behaves differently and goes on the create request alone.

```python
first = client.beta.messages.create(
    model="claude-opus-5-6", max_tokens=16000, cache_control={"type": "ephemeral"},
    system=SYSTEM, messages=history + new_messages,
    thread={"type": "create"}, betas=["message-threads-2026-08-12"],
)
second = client.beta.messages.create(
    model="claude-opus-5-6", max_tokens=16000, cache_control={"type": "ephemeral"},
    messages=[{"role": "user", "content": "How long does standard shipping take?"}],
    thread={"type": "continue", "previous_message_id": first.id},
    betas=["message-threads-2026-08-12"],
)
```